A person who wants Claude to edit documents or run a script against files stored on their own machine can do that in Claude Desktop on third-party (3P), which works directly with local files just as standard Claude Desktop does. The person attaches one or more folders to the session. The agent is then able to read, create and modify files within them, while any code it runs against them executes in the sandbox VM. These attached folders are called workspace folders.